**Selecting fields, lists and matching entries in a token**

Three operations are available for pulling groups out of a list of objects in an identity provider's token on the Claude apps gateway. To step into a field, write `.name` or `['name']`. To visit every entry of a list, write `[*]`. To keep only the entries whose `field` equals a given string, write `[?@.field=='value']`. These are the parts of RFC 9535 JSONPath supported by `oidc.groups_jsonpath` in `gateway.yaml`, a key that every replica must be on v2.1.331 or later to boot with.